**Q: I check our Claude Enterprise settings every so often, and I can never remember what things looked like last time. Is there a way to spot what's different since then?**

The security center helps with that in two ways. First, it shows trends over time, so you can see how your organization's results have moved. Second, it places markers on security controls that were recently added and on controls whose value recently changed, which tells you where to look first.

To reach it, open your account menu in Claude, choose "Organization settings," and select "Security posture." The results being tracked are comparisons between your organization's Claude settings and Anthropic's recommended configuration across chats, Claude Cowork, and Claude Code.